Ingrid builds games on a Windows desktop and keeps a MacBook for other work. She runs Claude Code on both and wants the session on one machine to pass a note to the session on the other.

Claude Code 2.1.239 made cross-session messaging available on Windows. Sessions across a user's machines can message each other with `SendMessage` and find each other with `ListAgents`, as on macOS and Linux.

The same version changed what the listing shows. `ListAgents` tells a session its own name, the one peers use to message it. `ListAgents` and `/list-agents` also list live teammates; previously only subagents and other sessions appeared, so a reachable teammate looked absent. Ingrid can see the list herself by typing:

```
/list-agents
```